**Why one request used more of a plan than expected**

A freelance market analyst named Tomasz sent Claude a single message: look up competitor pricing online, run the calculations, and deliver a slide deck. Afterward he noticed that his Max plan's usage had moved more than it does when he asks a short question.

That pattern is expected in the unified Claude experience, where chat and Claude Cowork share one conversation (Pro, Max, and Ultra plans, plus Team and Enterprise plans with **Chat and Cowork unified** turned on). Longer tasks that search the web, run code, or create files generally consume more usage than a quick question. His request involved web searches, calculations, and a finished file. Claude searches the web when it helps, with no toggle to turn on.

Tomasz can watch his consumption in **Settings > Usage**, and the support article "Usage limit best practices" describes ways to use less.